Two requests landed on Diego's desk as release manager. Nobody should run `/deploy` in Claude Code until sign-off is recorded, and reviewers are tired of pasting the team checklist every time they start the review skill.

Both fit the `UserPromptExpansion` hook event, which runs when a typed command expands into a prompt, before Claude sees it. For the first request, a hook with the matcher `deploy` checks for an approval file and blocks `/deploy` when the file is missing:

```json
{
  "decision": "block",
  "reason": "Approval file not found"
}
```

For the second, a hook matching the review skill omits `decision` and returns the checklist as `additionalContext`, a string added to Claude's context alongside the expanded prompt:

```json
{
  "hookSpecificOutput": {
    "hookEventName": "UserPromptExpansion",
    "additionalContext": "Checklist: tests, naming, error handling"
  }
}
```